**Q: Languages for the ARAG Spain connector in Claude? Spanish only?**

It isn't limited to Spanish. The approved product sources behind the ARAG Spain Insurance Products connector for Claude are available in three languages: Spanish, Catalan and English. Beyond those, other compatible languages may be supported, on the condition that responses remain grounded in ARAG-approved documentation. A landlord asking about ARAG Home Rental in Catalan or English is therefore using a language in which approved product material exists, while support for any other language is conditional and not guaranteed.